Thomas Menard, Head of Agentic Platform and LAB at L'Oréal, named the Claude models that performed best in the company's tests of orchestration. "Through our tests, it's been proven that Claude 3.7, then 4 and now 4.5 Sonnet are by far the most capable and advanced models when it comes to drive sub-agents to fulfill the user needs," he said. The statement appears in the Claude case study on L'Oréal's conversational analytics system, where Claude directs specialized agents.